# Writing a Claude Code Prompt That Knows When It Is Done

A request to Claude Code has two jobs: to say what should exist when the work is over, and to give Claude a way to tell whether it got there. Four habits cover both jobs.

The first habit is to describe the outcome and leave the steps out. Claude Code can find the relevant files itself, so a prompt does not have to list them. This one names no file path and still works:

```text
add rate limiting to the public API and make sure existing tests still pass
```

The second habit is to put a check inside the request. When the same prompt asks Claude Code to run, test, compare, or verify something, Claude iterates and does not stop after its first attempt. The migration prompt below asks for the change, its execution, and a confirmation together:

```text
write the migration, run it against the dev database, and confirm the schema matches
```

The third habit concerns consistency. Naming an existing file, test, or pattern as a reference keeps new code in line with what the project already has:

```text
add a settings page that follows the same layout as the profile page
```

The fourth habit applies when the goal is performance or coverage. A metric and a threshold make completion unambiguous:

```text
get the bundle size under 200KB and show me what you removed
```

Here the metric is bundle size and the threshold is 200KB, so there is no doubt about whether the task is finished. All four prompts are examples, and details such as page names and numbers should be replaced with your own before sending.